Some imported data outlives the removal of an import in Claude Desktop (Claude for Government). After a zip file import from another computer is removed, data such as memory and skills is still on your machine. Files belonging to imported projects also survive removal, and deleting them is a step you take yourself. To find those project files, look in your home folder, where the default location is `Claude/Projects`.